Whether effort is `low` or `max`, asking Claude Opus 5.5 to skip thinking with `thinking: {"type": "disabled"}` ends in a 400 error. A developer who wants to steer reasoning and cost turns to the effort level instead, and at `xhigh` or `max` also sets a large `max_tokens`, since thinking and response text share that hard limit on output. The reason is that Claude Opus 5.5 keeps adaptive thinking permanently on.